An in-house M&A lawyer rushed through the short setup last week, and now the drafts she gets use thresholds her team never applies. The fix in Anthropic's corporate-legal plugin (claude-for-legal repository) is the full, 15-minute version of its cold-start interview, which she can upgrade to at any time:

```
/corporate-legal:cold-start-interview --full
```

The skill's preamble lists what the full setup adds beyond the 2-minute one: her real materiality thresholds, house consent and minutes formats taken from seed documents, her entity list and compliance cadence, the deal-team briefing cadence, and an escalation matrix. Seed documents are samples she shares, such as prior minutes or consents, from which the house format is extracted. The quick path fills thresholds and formats with working defaults, whereas the full path records how her team actually works.